**We have 200 prompt templates. Output tokens are free on a warm-up call, so why not warm them all at deploy?**

Output is unbilled on a `max_tokens: 0` request, but the cache write is not. On the Claude API every distinct prefix you pre-warm is its own ~1.25× cache write, reported in `cache_creation_input_tokens`. Warming 200 templates on the chance that someone uses them means 200 such writes, and the cost can exceed the latency you save. The TTL (time to live) applies to these entries as well, with 5 minutes for the default cache.

Skip speculative warming of many prefixes. Reserve the pre-warm for a shared prefix that is large enough to be noticeably slow when cold, where users see first-request latency and you have a moment before traffic to send it.